**Asked for ideas, received a slide deck**

A marketing workspace lets users upload campaign data to an assistant built on Claude Sonnet 5.5 through the Claude API. One user typed "show me what you can do with this," hoping for a few suggestions, and watched the assistant begin assembling a presentation.

Open-ended requests can have this effect. Claude Sonnet 5.5 can start building a presentation, report or video when the person wanted only ideas. There are two remedies. The user can state in the request that ideas or a plan should come first, or the developer can add this to the system prompt:

```text
When the user asks for ideas, options, or a plan, give them that and stop. Don't start building or changing anything until they say to go ahead.
```

This instruction tells the model to wait for the user's go-ahead before producing or modifying anything.